# Decision guide: which site handles your Admin API key replacement?

Admin API keys let programs manage Claude Console and Claude Enterprise organizations; they can't call Claude. Whether you hold a Console Admin API key or an Enterprise Admin API key, replacement runs in one sequence: make a new key, switch the program over, delete the old key. What changes is the website where the work happens.

**Is the organization managed in the Claude Console?** Your key is a Console Admin API key. When its successor is working, go to https://platform.claude.com/keys/admin-keys, the **Admin keys** page, to delete it.

**Is it a Claude Enterprise organization, with a key for that organization alone?** You hold an Enterprise Admin API key. Its deletion happens in claude.ai: choose **API** under **Organization settings** to reach the API settings page (https://claude.ai/admin-settings/api-access).

**Does the key being replaced read other organizations too?** A key newly created in claude.ai covers only your own organization, so it won't match the old key's reach. Take the Centralized Management route. Keys that span all organizations under a parent organization are both created and deleted at https://admin.claude.com/api-keys, the **API keys** page of admin.claude.com, under **Identity and access**. This route requires the parent organization to be enrolled in Centralized Management and to include a Claude Enterprise organization. If it isn't eligible, create a key in each organization.

The role needed on admin.claude.com follows the scopes: Compliance API scopes call for a parent organization owner, while a key with group scopes only can be handled by a parent organization owner or admin.